A health insurance payer reviewing prior authorization requests needs one place that says when a request should be approved, held as pending or denied. In Anthropic's anthropics/healthcare repository on GitHub, the Prior Authorization Review Skill keeps those APPROVE, PENDING and DENY rules in a single file, and that file tells Claude always to read it before making any decision, so that the current policy is understood. The file is the Prior Authorization Decision Rubric, found at `plugins/healthcare/skills/prior-auth/references/rubric.md`. Recommendations produced from it require review by appropriate professionals before they become final.